At contract renewal, a usage-based Claude Enterprise organization that has Chat and Chat + Claude Code seats ends up with one seat type for everyone. The change is automatic, and it applies to every user regardless of which of the two older seats they held. A person who was on a Chat seat lands on a seat that includes Claude Code access. That all-inclusive seat, priced per user per month, is the Enterprise seat.